**Q: I assumed Claude Code configuration was purely up to each developer, so an organization can't dictate which tools or files it touches. Is that so?**

That assumption doesn't hold on Claude business plans. Among the admin controls Anthropic announced on August 20, 2025 were managed policy settings, which let admins deploy and enforce settings across all Claude Code users so that the coding agent's setup matches internal policies. Anthropic named three kinds of settings that this includes: tool permissions, file access restrictions and MCP server configurations. The other admin controls announced that day were self-serve seat management, granular spend controls and usage analytics.